The Claude API's low credit balance message is returned when an organization's credit balance is exhausted, for example after the monthly credits from a Claude Max, Ultra, or Team plan are spent and no purchased credits remain. Requests return this text:

```text
Your credit balance is too low to access the Anthropic API. Please go to Plans & Billing to upgrade or purchase credits.
```